Omar asked Claude to create one empty file, the turn failed before anything ran, and the log on his server looks clean. He is a network administrator testing a runner for a Claude Code self-hosted environment, the public beta on Team and Enterprise plans that runs cloud sessions inside an organization's network.

His test session used auto mode on Claude Code v2.1.341 or later, which the check requires on runner and session, and the command was:

```text
touch /tmp/auto-mode-check
```

The log has no `auto mode server check` line, so the test is inconclusive. A clean log doesn't clear the network path: a proxy or gateway that rejects model requests asking for the server-side classifier review can fail the turn without a warning in the runner's log. Since the turn failed before the command ran, Omar checks for such rejections. If he finds them, he has the proxy pass the review request and results through.